`computer_20251124`, an earlier beta version of Claude's computer use tool, reaches additional models on Amazon Bedrock. There, Claude Fable 5.2, Claude Mythos 5.2, Claude Opus 5.5, Claude Sonnet 5.5 and Claude Haiku 5.5 accept it with the `computer-use-2025-11-24` beta header. The platform matters: on the Claude API, Claude Opus 5.5 accepts only the `computer_toolset_20260801` toolset and returns a 400 error for earlier versions.